Renske manages Claude for a logistics company. Every Friday her script downloads all recorded events and searches them for organization setting changes, which is slow and noisy.

The Claude Compliance API can do that filtering itself. `GET /v1/compliance/activities` lists activities for the authenticated tenant, meaning the caller's parent organization, or the organization itself when it has no parent. The optional `activity_types[]` query parameter takes an array of type names, including organization-setting events whose names start with `org_`.

```http
GET /v1/compliance/activities?activity_types[]=org_cowork_enabled
```

A request cannot combine `activity_types[]` with `exclude_activity_types[]`, so Renske chooses one or the other. Results are paginated, and a page may hold fewer than `limit` activities while `has_more` is `true`. Her script keeps paging until `has_more` is `false`.